An engineer at a ferry operator wants a small script that reads organization activity from Claude Platform on AWS using the AWS credentials it already has. The Compliance API provides this through its Activity Feed, but someone must switch it on first.

On Claude Platform on AWS, the Compliance API is turned on in the Claude Console. The person doing it needs two things together: the Admin role and the `UpdateComplianceSettings` IAM action. If the engineer holds only one of them, a colleague with both has to enable it, or the missing one must be granted.

Once the Compliance API is on, AWS credentials can read its Activity Feed. The same credentials can also call the Safety Cases API, which is in beta.